An editor at a nonprofit spends much of her week in the feedback left on draft posts. Some notes need an answer, some discussions are finished, and a few remarks were left by mistake. She asks which of these chores Claude has tools for.

Her team uses Typefully, a social media scheduler, and its integration on Claude's marketplace lists six tools for comments and threads among its 24. Three are named for comments: `create_comment`, `list_comments` and `delete_comment`. Three more have thread in the name: `comments_add_comment_to_thread`, `comments_resolve_thread` and `delete_thread`. The listing also says a user can ask Claude to add, reply to, and resolve comments on drafts, so the editor can phrase her requests in those everyday terms once Typefully is connected.